**A $0.10 USD cache read**

At $0.10 USD per million tokens, down from a launch price of $0.20 USD, one Claude Platform model reads cached prompt tokens for half of what Claude Sonnet 5 charges. A cache read is context reused from the prompt cache on a later request. The model is Claude Sonnet 5.5, and apart from cache reads its prices are the same as Claude Sonnet 5's. No single cache-read rate holds across all Claude models; this one belongs to Sonnet 5.5.